A school-timetabling agent on the Claude API kills any job that makes more than a set number of calls. Its developer is puzzled that Claude never hurries as that number approaches and is simply cut off in the middle of moving classes around.

Claude never hurries because the limit is a stop. A stop is enforced from outside the model, by the application's code or by the API, and Claude cannot see it. The other kind of limit is a signal: a count shown to Claude so that it can pace itself, with nothing enforcing it.

What separates the two is who acts on the limit. The code or the API acts on a stop, and Claude alone acts on a signal. For the timetabler, the signal that matches a cap on calls is a last-call message, which tells Claude on the turn before the cap that its next call is its last.